# Claude Sonnet 4.6 and Claude Opus 5.6 side by side in the OpenAI Python SDK

Two Claude models need different request bodies when called through Anthropic's OpenAI SDK compatibility layer. The differences concern thinking and the sampling fields.

| Setting | Claude Sonnet 4.6 | Claude Opus 5.6 |
| --- | --- | --- |
| Thinking | Send `{"type": "enabled", "budget_tokens": N}` | On by default; omit `thinking` |
| `temperature` | 0 to 1 inclusive; higher values capped at 1 | Below 1 returns a 400 error; omit |
| `top_p` | Passed through to the model | Anything but `0.99` returns a 400 error; omit |

The Opus 5.6 thinking rule covers Claude 5 and later models plus Claude Mythos Preview; all other models use the `enabled` object. The sampling restrictions begin earlier, at Claude 4.7, and also cover Claude Mythos Preview. Setting `temperature` and `top_p` in the same request returns a 400 error as well.

For the budget, `N` has a floor of 1,024 and must stay below whichever of `max_tokens` or `max_completion_tokens` the request sets. Since the OpenAI SDK defines no `thinking` argument, Python code places it in `extra_body`:

```python
import os

from openai import OpenAI

client = OpenAI(
    api_key=os.environ.get("ANTHROPIC_API_KEY"),
    base_url="https://api.anthropic.com/v1/",
)
messages = [{"role": "user", "content": "Who are you?"}]

sonnet = client.chat.completions.create(
    model="claude-sonnet-4-6",
    messages=messages,
    extra_body={"thinking": {"type": "enabled", "budget_tokens": 2000}},
)

opus = client.chat.completions.create(
    model="claude-opus-5-6",
    messages=messages,
)
```

The Opus 5.6 call has thinking on with no extra field. Neither call sets a sampling field.